The lead-finder skill in Anthropic's Small Business plugin tells Claude how to record an email address that was pattern-matched from other addresses at the same company: label its confidence as inferred and not verified, and do not present it as fact. The skill's good example of a prospect row looks like this:

```
Contact: Dana Whitfield, Facilities Director
Route:   dana.whitfield@ridgelinepg.com
Confidence: inferred — pattern-matched from two other addresses at this
            company, not verified
```

The downstream outreach step treats inferred addresses differently, which it can only do if the confidence level is honest.